**Q: I'm a clinician, not a statistician, and I've reached the statistics chapter of the NIH/FDA template in Anthropic's clinical-trial-protocol skill. What is it meant to accomplish, and what should I read first?**

Section 9, "Statistical Considerations", says its subsections should describe the protocol's statistical tests and analysis plans. They should show how the study will answer the most important questions with precision and a minimum of bias while remaining feasible. The template points to two references where many of the elements can be found: the International Conference on Harmonisation (ICH) Guidance for Industry E9, "Statistical Principles for Clinical Trials", and the CONSORT statement, which describes standards for improving the quality of reporting randomized controlled trials. Your text goes under the subheadings, with none directly under the Section 9 heading.